**How do I check that a slash command's argument is an allowed value?**

One way is inline bash with `grep`, as shown in the "Validated Input Command" example of the plugin-dev command-development skill for Claude Code. The file `commands/build-env.md` takes an environment name and tests it at the top of the prompt:

```markdown
---
description: Build for specific environment with validation
argument-hint: [environment]
allowed-tools: Bash(*)
---

Validate environment argument: !`echo "$1" | grep -E "^(dev|staging|prod)$" && echo "VALID" || echo "INVALID"`
```

The !` syntax executes bash from within the command, and `$1` is the first argument. The pattern accepts exactly `dev`, `staging` or `prod`, in which case the line echoes "VALID". Any other value produces "INVALID". The frontmatter sets `allowed-tools: Bash(*)` and hints that the argument is an environment.